Seeing `web-fetch` in the `agents` list isn't enough to tell whether a `claude -p` or Agent SDK run delegates page fetches, because that entry remains after the subagent has been turned off. The `tools` list is what differs. With Claude Code's page-reading subagent active, `WebFetch` is absent from `tools`; once the subagent is off, `WebFetch` is back. Both lists are part of the `system/init` event.